`companyAnnouncements` in a computer's Claude Code managed settings stops applying once a developer signs in to an organization managed in the Enterprise Admin Console, and so does `autoMemoryEnabled` when its value is `false`. An admin can enter both in the console. A second group also stops applying but has no console equivalent: added directories, `claudeMdExcludes`, and display preferences. For those three, the developer's own settings decide.